To call Claude on Amazon Bedrock from Ruby with a bearer token, which stands in for AWS credentials, supply two values when creating the client: the token and the AWS region. The Anthropic Ruby SDK names the token keyword `api_key:` and the region keyword `aws_region:`. Both are arguments of `Anthropic::BedrockClient.new`, whose result exposes `messages.create`.

```ruby
require "anthropic"

client = Anthropic::BedrockClient.new(api_key: "your-bearer-token", aws_region: "us-west-2")

message = client.messages.create(
  model: "us.anthropic.claude-opus-4-6-v1",
  max_tokens: 1024,
  messages: [{role: "user", content: "List three soup ingredients."}]
)
```